Welcome, onboarding, re-engagement and lifecycle messages can be planned as Mailchimp Marketing Automation Flows with help from a skill in a Claude marketplace plugin. According to the listing for that plugin, Mailchimp Skills – Automations.app, the planning sets out clear timing, branches and exit rules for the flows. The skill responsible appears there as `mailchimp-automation-flows`.